**The database stays, but its password and keys don't**

Keeping an outside database useful takes preparation before a Kubernetes uninstall of self-hosted Claude Managed Agents. The data isn't touched, yet the Secrets that go with it are deleted with their namespace. Save the encryption key, the password, and whatever earlier keys `CMA_STORE__CREDENTIALS_ENCRYPTION_KEYS_RETIRING` contains. If the server values file sets `earlierNames: true`, expect different, earlier Secret names. Otherwise, the Secrets to open are `cma-server-db` and `cma-server-keys`.